**Worked Example: Contextualizing One Section of a Report**

A team is indexing a multi-section report for retrieval-augmented generation (RAG) and applies contextual retrieval, the technique in which Claude writes a short snippet placing each chunk within its source document. This example follows one chunk.

*The input.* The chunk is headed "Section 1: Software Engineering" and mentions an incident from 2023.

*The snippet.* After reading the chunk alongside the report, Claude might produce two observations: the section is part of a larger report about a cross-discipline group, and the incident ID it cites is also mentioned in the Cybersecurity Analysis section.

*The merge.* The snippet and the original chunk are combined into one piece of text, known as the contextualized chunk. The team stores this version, not the bare chunk, in both indexes that the retriever searches: the vector index and the BM25 index.

*Why this document qualifies.* An incident that spans the engineering and cybersecurity sections is a relationship between sections, and complex internal relationships of that kind are one of the conditions under which contextual retrieval is most valuable. The others are chunks that reference concepts defined elsewhere, retrieval that depends on document structure, and content such as technical documents, reports, or academic papers.

*What it costs.* Generating the snippet required an API call to Claude that standard chunking would not have made, and the remaining chunks need the same treatment. Indexing therefore takes longer and costs more. For a complex document like this report, where context matters, retrieval accuracy can improve significantly in exchange.